**Our AI pilots went well. What does Anthropic's retail guide say it takes to roll them out across the whole company?**

Anthropic's Enterprise AI Transformation Guide for Retail covers this in Step 3, titled "Scale impact." It says that getting from successful pilots to enterprise-wide transformation requires three things. The first is structured training programs that build genuine AI capability. The second is centers of excellence, meaning specialized teams that sustain and expand AI capabilities, and these should include domain experts from merchandising, marketing and operations. The third is governance that scales as adoption grows while maintaining brand consistency and customer privacy.